`sendVideoFrame` is the method that the Zoom plugin's virtual camera example for the Windows Meeting SDK calls on its stored sender, `video_sender_`, to send one frame. It takes the buffer, width, height, frame length and a final argument of 0. The frame length is computed from the converted YUV matrix as `yuv.total() * yuv.elemSize()`. The call returns an `SDKError`, which is compared with `SDKERR_SUCCESS`.

```cpp
int frameLen = yuv.total() * yuv.elemSize();
SDKError err = video_sender_->sendVideoFrame(buffer, width, height, frameLen, 0);
```